In a Claude Code conversation on Fable, the provider decides whether one built-in subagent stays on Fable or uses Opus. Three setups give it Opus: an LLM gateway reached through `ANTHROPIC_BASE_URL`, an Anthropic Console account, and a Claude subscription. Any other provider keeps it on Fable, and that includes Claude Platform on AWS even though that option calls the Anthropic API. The subagent with this behavior is Explore.